**Getting the reply text out of a successful batch result**

A craft brewery's label printer needs plain strings. Its developer had Claude write tasting notes for every beer in one bulk submission, and now he holds result objects without knowing where the words are.

With the Message Batches API in the Anthropic C# SDK, each `item` comes from `client.Messages.Batches.ResultsStreaming(batch.ID)`. For a request that succeeded, `item.Result.TryPickSucceeded(out var ok)` returns true, and `ok.Message` holds the message. The message's `Content` is made of blocks, so the code unwraps each block's `Value`, keeps the ones of type `TextBlock`, and reads `Text`:

```csharp
if (item.Result.TryPickSucceeded(out var ok))
{
    foreach (var text in ok.Message.Content.Select(b => b.Value).OfType<TextBlock>())
    {
        Console.WriteLine($"{item.CustomID}: {text.Text}");
    }
}
```

`Select` and `OfType` need `using System.Linq;`. Printing `item.CustomID`, the label set on the request, ties each note to its beer, since results can come in any order.